Tool calls in a solar-panel monitoring service started failing with `400` errors once the application moved to a self-hosted Claude Managed Agents server. The failures all come from one step: a worker draws a chart of daily output, publishes it at a web address, and hands that address back as the image in its result.

This is a rule of the self-hosted server. Workers can't return images or documents by URL, and the server answers with a `400` error whenever a worker's tool result has a `url` source. A PDF report returned the same way would be rejected just like the chart. The developer needs to search the worker code for tool results that use a `url` source and rewrite each one so that it no longer refers to the image or document by URL.